In Anthropic's anthropics/skills repository, the internal-comms skill's company newsletter guide describes the style it wants for each bullet. Bullets should be short and to the point, probably no longer than about 1-2 sentences apiece. Claude is to write in the "we" voice, as a member of the company, and many bullets should say "we did this" or "we did that".